**Q: Claude Opus 5.5: keep-alive pings or 1-hour cache?**

It depends on how many turns follow a pause. A keep-alive is a request sent with `max_tokens: 1` to refresh the 5-minute prompt cache. In Anthropic's triage-job measurement on Claude Opus 5.5, covering `medium` and `high` effort, keep-alives cost 8% to 18% less than the 1-hour setting when 5% or 10% of turns were paused. With a pause ahead of every turn, keep-alives cost more:

| Pause before every turn | Extra cost over the 1-hour setting |
| --- | --- |
| 6 minutes | 4% to 6% |
| 20 minutes | 9% to 10% |
| 45 minutes | 56% to 58% |

Occasional pauses favored keep-alives, and constant pauses favored the 1-hour duration.